# Review notes: draft model plan for a Claude Enterprise organization

These comments respond to four statements in a draft rollout plan.

**Draft: "We'll leave the default model unconfigured so it never changes."**
This has the opposite effect. In Claude Enterprise, every new conversation starts on a default model on each surface that supports it (a surface being a place members use Claude, such as Claude chat). Out of the box that default follows Anthropic's, which updates as models are released and retired. A stable starting model requires choosing an organization default. Also add a caveat: where the chosen model isn't available in a product, that product falls back to Anthropic's recommendation.

**Draft: "One model for all teams."**
Reconsider this on task fit. Coding teams may get more from starting on the most capable model, and a team doing routine drafting may not need that much capability. A default set per role starts each group on the model that matches its work. A restriction keeps a costly model out of the picker for a group that won't gain significant benefit from it.

**Draft: "The platform lead will control Claude Code's models through managed settings."**
Only partly correct. Claude Code's managed settings can pin its default model. Which models Claude Code has available remains governed on the Models page in organization settings, so the plan needs an owner for that page too.

**Draft: "Effort can't be preset."**
It can. Effort is how much work the model puts into a response, and more effort costs more tokens. A default effort level can accompany a default model for the organization or for a role. One setting starts every new conversation on those defaults, and the plan should label it as beta.